**A deny list blocks the model behind Claude Code's Default option**

The Default option in Claude Code resolves to a specific model, and an administrator's managed deny list can cover that model. In that case choosing Default, for instance with `/model default`, is refused and the session doesn't change models. You have two ways forward: open `/model` and choose a permitted model by its name, or have the administrator change the `deniedModels` or `availableModels` managed setting. You can recognize this case when the "Can't switch to the default model" error continues with `your organization's managed settings block it ... in "deniedModels"`.